**Q: How do experienced authors decide which knowledge deserves a place in a new Agent Skill? Brainstorming gives me an endless list.**

Replace the brainstorm with a real task. Solve the problem using normal prompting with the Claude instance that will help you author the Skill (called Claude A), with no Skill involved. Along the way you will naturally supply context, explain preferences and share procedural knowledge. Watch for what you provide repeatedly, and afterward identify which of it would be useful for similar future tasks. That context is the Skill's content. A BigQuery analysis, for example, might surface table names, field definitions, common query patterns, and filtering rules such as "always exclude test accounts."